Jumping between unrelated tutorials has left a junior developer at a ferry-booking company with patches of knowledge and no order to them. He has been asked to help with a Claude integration next quarter. What he wants is material that takes him through building with Claude one step after another.

Courses are the Claude Platform learning resource designed that way. They offer step-by-step lessons on building with Claude, and they are hosted at:

```
https://academy.claude.com/courses
```

The address is on academy.claude.com, a different host from the documentation at platform.claude.com, so it is worth saving exactly as written. He can go there, pick a course and follow its lessons in sequence. When he later wants code to reproduce in the booking system, the Claude Cookbook at https://platform.claude.com/cookbook has replicable samples and implementations.